A bakery owner has a menu site and wants customers to reach it at the bakery's own web address. Her nephew, who helps with technical matters, wants to know whether the publishing plugin she uses with Claude has anything for domain names and DNS, the system of records behind web addresses.

The plugin is Spacefast, and its Claude marketplace listing says a user can "connect your own domain". Among its listed tools, four concern domains and DNS:

```
addSpaceCustomDomain
checkDomainAvailabilityBatch
applyDomainDnsRecordBatch
attachDomainDnsProviderZone
```

By their names, the first relates to a custom domain for a Space, which is the unit a team publishes and manages in Spacefast. The second relates to domain availability, the third to DNS records, and the fourth to a DNS provider's zone. Two of the four names end in `Batch`.